**Newbie here: what is a "domain claim", and does it matter for Compliance API user preferences if someone simply ignored one?**

A domain claim gives people a choice: move their personal account's data into an organization, or start fresh without that data. Ignoring it does matter. The user preferences endpoint (beta, Claude Enterprise only) withholds a member's instructions if they let the response deadline pass, and equally if they picked the fresh start. Both values are affected: `conversation_preferences` from claude.ai and `cowork_global_instructions` from Cowork.

The claim doesn't have to be yours. One involving any organization counts, even an organization outside your parent organization. Affected members drop out of the default response and show `null` for both values under `include_unset=true`.